Up to three bug-introducing pull requests, plus similar healthy ones with no known bug, are what Claude gathers when you start building an eval for `/code-review` in Claude Code. You choose where it looks: point it to the place where your incidents are recorded, or let it work only from Git history. The resulting list of past pull requests, mixing later-fixed bugs with healthy changes, is called the test set, and it is created through the public beta command `/eval-builder`.